A freelance developer wants every shell command Claude runs to stay confined, and he has no intention of loosening that. He still needs someone to walk through the checkout flow of his client's shopping app, and so far he has been tapping through it by hand and pasting screenshots into the chat.

He can hand that work to Claude in Claude Code Desktop on macOS, where the iOS Simulator pane is in public beta. With Bash sandboxing and strict sandbox mode on, Claude's simulator tools refuse to build the app, run it, or open URLs, but interacting with an app that is already running remains possible. He runs the app on a simulator from Xcode himself, then asks Claude to tap, type, and take screenshots on that simulator:

```text
My app is running on the iPhone 17 simulator. Tap through checkout, type a test coupon code, and take screenshots.
```